A user's screen share in the Zoom Video SDK for Web can be ended without the user choosing to end it, so an app's own record of whether it is sharing needs updating. The `ScreenShareManager` class in the Zoom plugin's example keeps that record in `isSharing` and resets it to false in an event handler. That handler is attached to `passively-stop-share`, whose payload gives the reason for the forced stop.

```javascript
// When you're forced to stop sharing
this.client.on('passively-stop-share', (payload) => {
  console.log('Forced to stop sharing. Reason:', payload);
  this.isSharing = false;
});
```